**Prose that takes two passes to understand**

Readers may report that answers from Claude Opus 5.6 are difficult to follow. The fix to try is a deletion from the system prompt. In Anthropic's testing, the model's writing became more natural, and so easier to read, when certain instructions were absent. A directive to sacrifice grammar for the sake of shorter output is one example. Instructions like that are outdated style rules, and they're what to take out.